**The Blocked List tag of the Zoom Phone API**

Blocked List is a Zoom Phone API tag with five operations, according to the Phone API reference in the partner-built Zoom plugin of Anthropic's knowledge-work-plugins repository. Two operations act on the collection path: GET lists blocked lists and POST creates one. The other three act on a single blocked list identified by `blockedListId`, where GET returns its details, PATCH updates it and DELETE deletes it.

```
GET    /phone/blocked_list                   listBlockedList
POST   /phone/blocked_list                   addAnumberToBlockedList
GET    /phone/blocked_list/{blockedListId}   getABlockedList
PATCH  /phone/blocked_list/{blockedListId}   updateBlockedList
DELETE /phone/blocked_list/{blockedListId}   deleteABlockedList
```